The link between a company's internal organization (for staff use of Claude) and its customer-traffic organization is still required for Enterprise Frontier Safeguards (EFS, in beta) when customers already have EFS. Making it takes an admin of the customer-traffic organization and of every organization linked to it. With the link in place, someone who administers only the internal organization can go ahead and set up EFS in the Claude Console.